**`authorization_servers` and tunnel routes**

`authorization_servers` is an entry in an MCP server's `/.well-known/oauth-protected-resource` document. It needs checking before you add a connector for a Claude Enterprise MCP tunnel when the OAuth authorization server is inside your network or its source-IP allowlist blocks Anthropic, and that server has both a tunnel route and split metadata. The entry must list the hostname of that route, or sign-in can fail. Edit the document if the hostname is absent. If it's listed, go on with the standard connector steps.